**Q: I've run Claude Code headless for a while and assumed `fileCheckpointingEnabled` in settings.json governs `-p` runs and Agent SDK sessions like any other session. Correct?**

Mostly not. In a non-interactive `-p` run or an Agent SDK session, Claude Code ignores `fileCheckpointingEnabled`, the key that controls the file snapshots `/rewind` restores. There is one exception: when your organization's managed settings set the key to `false`, checkpointing stays off in those sessions. That exception needs Claude Code v2.1.331 or later. A value in your user, project or local settings file changes nothing for these sessions. They have their own switches: the SDK's `enableFileCheckpointing` option, and `CLAUDE_CODE_ENABLE_SDK_FILE_CHECKPOINTING=true` for a bare `-p` run.